The first validation command in the WebSockets runbook of the Zoom plugin, a partner-built Claude plugin in anthropics/knowledge-work-plugins, tests an S2S (server-to-server) token request. It is a curl POST to `https://zoom.us/oauth/token`. The `Authorization: Basic` header carries the client ID and client secret, joined by a colon and base64-encoded, and the form-encoded body supplies the grant type and account ID.

```bash
curl -X POST "https://zoom.us/oauth/token" \
  -H "Authorization: Basic $(printf '%s:%s' "$ZOOM_CLIENT_ID" "$ZOOM_CLIENT_SECRET" | base64)" \
  -H "Content-Type: application/x-www-form-urlencoded" \
  -d "grant_type=account_credentials&account_id=$ZOOM_ACCOUNT_ID"
```